Claude Opus models from 4.5 through 5.6 differ in the size of the tool use system prompt, the prompt that the Claude API adds automatically when at least one tool is provided. With `tool_choice` set to `auto` or `none`, the counts are:

| Model | Tokens |
| :-- | :-- |
| Claude Opus 5.6 | 285 |
| Claude Opus 5.5 | 286 |
| Claude Opus 5 | 286 |
| Claude Opus 4.8 | 290 |
| Claude Opus 4.7 | 675 |
| Claude Opus 4.6 | 497 |
| Claude Opus 4.5 | 496 |

These tokens are added to the request's normal input and output tokens.